The `roles` filter of the `anthropic_organization_users` data source, part of the public beta Anthropic Terraform provider, accepts different values depending on the organization type. Console and API organizations accept `user`, `developer`, `billing`, `admin` and `claude_code_user`. Claude Enterprise organizations accept `user`, `owner`, `primary_owner`, `membership_admin` and `managed`. Only `user` appears in both sets.

```hcl
# Console or API organization
data "anthropic_organization_users" "devs" {
  roles = ["developer", "claude_code_user"]
}
```